**The `hooks:` and `calls:` lines of `claude plugin validate`**

`hooks:` and `calls:` are two lines that `claude plugin validate` prints for a Claude Code mod (v2.1.287 or later). `hooks:` lists the events the hooks module handles, with each filter shown in braces. `calls:` lists the methods of the mods API, `$`, that the module uses.

```text
  ❯ ./register.js hooks: session.start, tool.call, command.run{command=tally}, ui.render{component=Spinner}
  ❯ ./register.js calls: $.command.register, $.ui.invalidate
```

An event absent from the `hooks:` lines signals a real problem, because Claude Code won't call that hook either.